**I need animation and pointer input in a mod's pane. Can that drawing code call `$.ui` and the rest of the mods API directly?**

Use the `Client` element for the animation, but that code can't call the API. In a Claude Code mod, `Client` is a region drawn by a second file of yours, meant for animation and pointer input, and it works in the terminal and the Desktop app. The second file gets no mods API. It talks to your hooks by posting data, which your mod receives as a `ui.message` event, so the code that needs the API belongs in your hook for that event. Should the file fail to load, draw, or run, your hooks receive a `ui.fault` event, which requires Claude Code v2.1.289 or later.